**Why a manifest's deletion block can be overridden**

Turning off deletion in the Claude for Outlook manifest is not enough when the organization also supplies a list of turned-off features from a bootstrap endpoint or through its own Entra claims. That supplied list takes the place of the one in the manifest, so an entry present only in the manifest drops out. To keep Claude from deleting mail, include `mail.delete` in every such place that returns `disabled_features`.